**Display defaults and limits in thinking configuration**

Display defaults and limits are two parts of thinking configuration on the Claude API, alongside the `thinking` field that configures the feature. Display defaults are the display settings that hold for thinking when a developer has not chosen otherwise. The limits are constraints that come into force on a request because it uses thinking. Both deserve attention when thinking is first added to an application on Claude Platform.